**`agents.update` and the rest of the agent methods**

`client.beta.agents.update` changes an existing agent in Claude Managed Agents (beta). Its companion for reading the agent's versions is a nested `list` call:

```
client.beta.agents.update          // Go: client.Beta.Agents.Update
client.beta.agents.versions.list   // Go: client.Beta.Agents.Versions.List
```

The left-hand names apply to Python and TypeScript. Four more methods complete the agent resource: `create`, `retrieve`, `list` and `archive`. Agents have no `delete`, and archiving one is permanent.